**Agent Proxy and the GitLab token in Claude Tag**

Agent Proxy is the Claude Tag mechanism that supplies the GitLab connector's token. On every API request to the GitLab host, the token is injected automatically, and the injection takes place at the network boundary, outside the sandbox. This covers GitLab API requests only. The token does not authenticate git, so cloning a private project or pushing over HTTPS still fails.